A school district's technology coordinator, Bartholomew, is helping staff search across their tools. Some colleagues have hooked up only email, others ask how to add the wiki, and he wonders whether anything deals with tools that cap how many requests they accept.

Anthropic's Enterprise Search plugin assigns these matters to its Source Management skill. Every tool that the plugin searches is an MCP connection, and this skill looks after those connections in four ways. It knows which MCP sources are available. It guides the user to connect new ones, which helps the colleagues who want to add a wiki. It manages source priority. Finally, it handles rate limits, the request caps that Bartholomew had in mind. Source Management is one of the plugin's three skills, working beside Search Strategy and Knowledge Synthesis.